Nadia runs a small candle shop that sells online and at markets. Her bookkeeping is under control, and she now wants an AI helper that can also bring in customers and that works with the store and payment tools she already has.

Anthropic announced a release of Claude for Small Business aimed at that shift. The release brings the product to 43 workflows and adds 27 new integrations with tools that small businesses already use. Those tools include Shopify, Salesforce, TikTok, Atlassian, Zoom, Xero, Gusto, Square, Stripe and Zapier, so Nadia can check her own list against those names. According to Anthropic, the new workflows extend Claude from running the back office to growing the business, which is the part of her work that she wanted help with.